**New to this: can I schedule the Security posture comparison at any hour, and what does one run actually do?**

Tie it to your daily re-read of the Compliance API's Activity Feed instead of an arbitrary hour. Start each run after that day's re-read completes, so that late activities are already stored. One run then goes like this:

1. Call List organizations to get each linked organization's `uuid`.
2. Call the Security posture endpoint once per organization.
3. Set aside anything that cannot be compared.
4. Group the organization's remaining stored attestation activities by security control, and keep the newest by `created_at`. That leaves one activity per control, or none.
5. Compare each control that is left with its response entry and assign a verdict: Match, Expected, or Look into.